**Q: I called `/v1/organizations/analytics/projects` and a bunch of our older projects never show up. I assumed it listed every project in the org. Is it a bug?**

Probably not, because this endpoint doesn't list every project. Get Project Usage (`GET /v1/organizations/analytics/projects`, a beta Claude API endpoint for Claude Enterprise organizations that needs a `read:analytics` key) covers only projects in the new projects experience. Classic projects are reported separately, by `/apps/chat/projects`. If the ones you're missing are classic projects, that is where their numbers are. An organization that has both kinds needs both endpoints to see all of its project activity.